"When exactly do we have to give notice, and what happens to the price if we don't?" a procurement lead asks about a design-software subscription. Two fields answer him in the record that the saas-msa-review skill, in the commercial-legal plugin of Anthropic's claude-for-legal repository, has Claude hand to the renewal-tracker skill:

```yaml
cancel_by_effective:            [ISO date — initial_term_end minus notice_period_days]
price_on_renewal:     [mechanism as written]
```

`cancel_by_effective` is a calculated ISO date: the end of the initial term (`initial_term_end`) minus the number of days of notice (`notice_period_days`). If his term ends on 2026-06-30 and the contract requires 60 days' notice, the value is 2026-05-01. `price_on_renewal` holds the price mechanism as the contract writes it.